**Q: What's the simplest way to get every turn of a long chat cached when I'm using the `thread` field on the Claude Messages API?**

Send a top-level `cache_control` on every request of the thread. Message threads (beta, header `message-threads-2026-08-12`) keep the conversation on the server but cache nothing for you. With the top-level field, the API applies the breakpoint to the last cacheable block of each request's `messages`.

Two conditions apply. The field is fixed for the thread, so keep it the same on the create request and every continue request; changing a fixed field returns a 400 `thread_fingerprint_mismatch`. Also, nothing is cached until the full conversation, together with `system` and `tools`, reaches the minimum cacheable length. The top-level field uses one of the 4 breakpoints that a request with `thread` can carry.